# Briefing: Who Was Surveyed for The 2026 State of AI Agents Report, and Two Headline Results

**Who ran it.** Anthropic produced The 2026 State of AI Agents Report on the basis of a survey conducted in partnership with Material, a research firm.

**When and where.** The survey took place in late 2025 and covered technical leaders in the United States.

**Sample.** Over 500 technical leaders took part, drawn from across company sizes and industries. Among them were engineering leaders, IT executives and technical decision-makers. Their organizations ranged from startups to large enterprises and spanned multiple sectors.

**Purpose.** Anthropic and Material set out to understand current patterns of AI agent adoption and future plans, including where leaders saw opportunity in 2026. In the report, agents are systems that reason through problems, make decisions and act autonomously.

**Result on deployment.** More than half of organizations, 57%, deployed agents for multi-stage workflows. That figure includes the 16% that had progressed to cross-functional processes spanning multiple teams, so the 16% is part of the 57% and is not added to it.

**Result on returns.** Eight in 10 organizations (80%) reported that their investments in AI agents were already delivering measurable economic returns. Anthropic characterized these returns as "not projected value or pilot results, but actual ROI," where ROI means return on investment. Another 1 in 10 said they expected agents to deliver more economic impact in the future.